A music festival app worked until its developer added a live stage-times lookup. The first message of a chat succeeds, and the request after the lookup comes back as an error. The preloaded lineup asks for source references, and the new lookup code leaves that setting out.

Both pieces of content are `search_result` blocks on the Claude Messages API, and their citation setting is all-or-nothing. Every search result in a request must have citations enabled, or every one must have them disabled, whether it came in a user message or in a `tool_result`. Citations are disabled by default, so the stage times disagree with the lineup. One shared Python helper removes the mismatch:

```python
from anthropic.types import SearchResultBlockParam, TextBlockParam

def citable(source, title, text):
    return SearchResultBlockParam(
        type="search_result",
        source=source,
        title=title,
        content=[TextBlockParam(type="text", text=text)],
        citations={"enabled": True},
    )
```

The app then builds the lineup and the stage times with the same function.